`Claude Tag version` is the setting that restores Claude Tag in a Slack channel stuck on Legacy, the earlier Claude in Slack. A channel on Legacy, whether set directly or inherited from a level above, responds to a mention with nothing but a notice that the legacy bot is retired. Set `Claude Tag version` to `New` on the channel itself, or on the level it inherits from: its workspace, or the organization-wide Slack page. The earlier admin page calls that top level `Default Slack access`.